To have a Claude Agent SDK agent load its persistent memory file, CLAUDE.md, a Python developer first saves it in the working directory, for example as `chief_of_staff_agent/CLAUDE.md`. Two options then complete the setup used in the Claude Cookbook's chief of staff tutorial of September 12, 2025: one naming the folder and one selecting project settings. They are `cwd` and `setting_sources`.

```python
from claude_agent_sdk import ClaudeAgentOptions, ClaudeSDKClient

async with ClaudeSDKClient(
    options=ClaudeAgentOptions(
        model="claude-opus-5-5",
        cwd="chief_of_staff_agent",
        setting_sources=["project"],
    )
) as agent:
    await agent.query("What's our current runway?")
```